Construction bids take a long time to price, so an estimating agent often keeps working in its sandbox after the contractor's token has been replaced on disk. The developer wonders how the running client notices.

The token comes from Linked billing, in the Claude Platform OAuth beta, and sits in the sandbox's credentials file. One route to the new token depends on time: the Anthropic SDK reads the file again in the last 2 minutes before `expires_at`, or the last 30 seconds in Java. The other follows an error. Within a few minutes of a refresh, a request with the earlier token gets a `401`, and the client can then reread the file and send the request with the new token.

The TypeScript and C# SDKs, used on their own, are the exception: that one request fails, and the app has to send it once more.